An editing tool for self-published novelists builds prompts such as "check the dialogue on page 30." The developer has two candidates for that number: one typed from the author's memory of the printed footer, and one shown in the toolbar of the app displaying the PDF.

For PDF support on the Claude API, the best practice is to use logical page numbers, meaning the ones a PDF viewer shows, whenever a prompt points at particular pages. The tool should take the number from the viewer.

In a Messages API request to `claude-opus-5-6`, the manuscript goes in a `document` content block. The text block after it cites the viewer's number, written here in Python:

```python
{"type": "text", "text": "Check the dialogue on page 30 for consistency."}
```

The upload screen can tell authors to copy page numbers from their viewer too.